The inventory-planner skill in Anthropic's small-business plugin has every reorder line show its work. Its example template covers item and SKU, both velocities (daily sales rates), stock, days of cover, lead time plus buffer, status, sizing rate, target, order and cost:

```
Merv 11 filter, 20x25x1        SKU FLT-2025
  Velocity      4.1/day (28d), 5.8/day (7d) — running hot
  On hand       38 units, none inbound
  Runs out      6.6 days of cover on the 5.8 rate (38 ÷ 5.8)
  Lead time     3 days (Ferguson) + 7-day buffer
  Status        ORDER NOW
  Sized on      4.1/day, the 28-day rate — the 7-day spike is one week old
  Target        258 units — 63 days (60 + 3 lead) × 4.1
  Order         240 units (258 − 38 on hand = 220, rounded up to 6 cases of 40)
  Cost          USD 888 at USD 3.70/unit
```